A user who opens Claude Desktop and finds that the organization's pre-configured SSH connections aren't in the environment picker yet may be on a device that moved to an Enterprise Admin Console organization. Connections defined in the console are absent at a launch until the app has downloaded the console's configuration. After that, the user gets the console's connections combined with any in Claude Code's managed settings on the device, but none from the former profile or its bootstrap server. The key that defines these connections is `sshConfigs`.